To avoid copying a file, a freelance web developer pointed his Claude Code plugin at an agent definition stored in a sibling folder, outside the plugin's own directory. His check now reports a failure:

```bash
claude plugin validate ./my-plugin
```

The result `Validation failed` means the manifest, `.claude-plugin/plugin.json`, has one of these problems:

- a type mismatch;
- a path that is missing or that escapes the plugin root, the plugin's top-level directory;
- an unknown key inside a `userConfig` option, `channels` entry, `lspServers` config or `monitors` entry.

His sibling folder is the second case. Skipping the check would not help, because Claude Code reports the same problem when it loads the plugin. The fix is to place the file inside the plugin and reference it there, as in `"agents": ["./agents/reviewer.md"]`.